**Decision guide: does "Beyond the basics with Claude Code" cover your question?**

A Claude Code user can check a question against the four topics that claude.com lists for "Beyond the basics with Claude Code," a Code with Claude session in San Francisco. According to its description, these topics are the mechanics that divide basic use of Claude Code from "real leverage."

*Is the question about running auto mode?* That matches a listed topic. The session is described as covering the safe use of Claude Code's auto mode, in the words "using auto mode safely."

*Does a team want to package what it knows?* Look to the topic on skills. The description presents skills as the way team knowledge gets packaged.

*Are there tools that need to be connected to Claude Code?* The relevant item is MCP, the Model Context Protocol, which the session description names as the way of "wiring tools in."

*Is the concern the quality of a CLAUDE.md file?* Doing CLAUDE.md well is the first of the four topics in the description.

A question that falls under CLAUDE.md, MCP, skills or auto mode is within the session's stated scope. Those four are the only topics that the description of "Beyond the basics with Claude Code" names.